Platform engineer Kofi follows a house naming scheme, so the Opus 4.8 deployment in his company's Microsoft Foundry resource is called `team-opus-prod`. Nothing in that name tells a tool which model sits behind it, and he would rather not rename it.

This matters because Claude Code reads the model from the deployment name in the model variables, such as `ANTHROPIC_DEFAULT_OPUS_MODEL`. There are two ways to make the model recognizable. One is to name each deployment with its model ID, such as `claude-opus-4-8`. The other is `modelOverrides`, a setting that maps a model to a deployment name.

Kofi keeps his scheme and adds this entry to `settings.json`:

```json
{
  "modelOverrides": {
    "claude-opus-4-8": "team-opus-prod"
  }
}
```

The model ID is the key and the deployment name is the value. Claude Code now knows that `team-opus-prod` serves Opus 4.8.